**Q: I use Claude Code every day, and I also maintain a small backend that calls the Claude API. Which of the two needs the Opus 5.6 prompt additions?**

Only the backend is a candidate. Anthropic's prompting patterns for Claude Opus 5.6, such as the text that narrows research or the text that asks for progress updates, target applications that call the API directly. In that kind of application, you write the system prompt and assemble each request yourself.

Claude Code builds its own requests and prompts, so you don't need to add these patterns to Claude Code itself. In your backend, add a pattern only where you see the behavior that it addresses, and otherwise keep the prompts you ran on Claude Opus 5.5.